The private channel level in Claude Tag, the beta Slack integration for Team and Enterprise plans, is the place for sensitive connections. Credentials or repositories added there sit on top of what the workspace grants and stay with a smaller group. A channel set up for legal work, for example, keeps its tools and memory separate from an engineering channel.